Daniel, a freelance developer, usually titles his commits with a plain phrase like "small fix". Before contributing to the Anthropic SDK for Python, he wants to be sure his change will appear in the release notes.

The CLAUDE.md guide of `anthropics/anthropic-sdk-python` says that Conventional Commits with a scope drive release-please, the tool that writes `CHANGELOG.md`, `src/anthropic/_version.py` and `.release-please-manifest.json` in each release PR. A subject begins with a type, followed by a scope in parentheses. The guide gives these examples:

```
feat(tools):
fix(client):
chore(internal):
```

The prefix matters because the changelog sections drop untyped subjects, so a commit titled "small fix" would be left out. Daniel's change corrects a bug in the client, so he starts his subject with `fix(client):` and then describes the fix.